Images and brands are the subject of eight tool names in a Claude marketplace plugin for custom apparel and merch. The image names use hyphens, as in `analyze-image` and `confirm-image-upload`, while the brand names use underscores. Both `brand_analyze` and `brand_extract_assets` have companions ending in `_start` and `_status`: `brand_analyze_start`, `brand_analyze_status`, `brand_extract_assets_start` and `brand_extract_assets_status`. All eight are listed by the Fourthwall plugin for Claude.